A developer adapting a Compliance API client that sends a Compliance Access Key or an Admin API key has to change the authentication step for certain deployments. If the organization reaches Claude through Claude Models on Google Cloud (Anthropic managed), the client authenticates with that platform's credentials rather than a key. The same holds for Claude Platform on AWS, where requests to `/v1/compliance/*` use the platform's credentials too.